`environments.NewWorkPoller` creates the Go SDK's work poller for Claude Managed Agents self-hosted environments, where your infrastructure pulls work items from Anthropic's queue and runs the tools. It takes a context, a client and an `environments.WorkPollerOptions` value with the fields `EnvironmentID`, `EnvironmentKey`, `BlockMs`, `ReclaimOlderThanMs`, `Drain` and `AutoStop`. Iterate the result with `Next()`, `Current()` and `Err()`.

```go
poller := environments.NewWorkPoller(ctx, client, environments.WorkPollerOptions{
	EnvironmentID:      environmentID,
	EnvironmentKey:     environmentKey,
	BlockMs:            param.Null[int64](),
	ReclaimOlderThanMs: param.NewOpt[int64](2000),
	Drain:              true,
	AutoStop:           param.NewOpt(false),
})
```